**Apps Claude cannot ask to use, and how edits are logged**

An organization can keep a list of apps that Claude cannot ask to use on members' computers during computer use; the block holds while this denied apps list is the one in use. The Compliance API reports edits as counts of app IDs. A new count of 0 signals a cleared list, and the new count (`current_value`) is never missing. An earlier count (`previous_value`) of 0 signals that no list existed, whereas null signals an unreadable stored list. The update type is `claude_computer_use_denied_apps_changed` (`ClaudeComputerUseDeniedAppsChanged`).